**Removing a Skill and every version in one call from Java**

Deleting a Skill through the beta Skills service of the Anthropic Java SDK was once refused while the Skill still had a version. Release 2.59.0, dated 2026-08-27, ended that refusal, so one deletion took all of the versions with it. Code that counted on the refusal as a safeguard lost it on upgrading. The result type was renamed too, with `BetaDeletedSkill` taking the place of `SkillDeleteResponse`. The method concerned is `delete` on `client.beta().skills()`.

```java
client.beta().skills().delete(...);  // 2.59.0: Skill and all versions, returns BetaDeletedSkill
```